# How to start raw recording with the Zoom Windows Meeting SDK

Raw Recording is the Zoom Meeting SDK method that gives an app raw meeting data under local recording permission. These steps follow the C++ pattern in the Zoom plugin's Windows raw video capture guide, in Anthropic's knowledge-work-plugins repository.

**1. Confirm permission.** Local recording has to be enabled for the meeting. The SDK user also needs one of three things: the host or co-host role, local recording permission granted by the host, or an OAuth app privilege token used when joining.

**2. Get into the meeting.** Initialize the SDK, authenticate with a JWT token, and join successfully, so that the status is `MEETING_STATUS_INMEETING`.

**3. Start raw recording.** Fetch the recording controller, check that recording can start, call `StartRawRecording()`, and pause 500 milliseconds so that recording can initialize.

```cpp
IMeetingRecordingController* recordingCtrl = 
    meetingService->GetMeetingRecordingController();

if (!recordingCtrl) {
    std::cerr << "[VIDEO] ERROR: Failed to get recording controller" << std::endl;
    return;
}

SDKError canStart = recordingCtrl->CanStartRecording(false, 0);
if (canStart != SDKERR_SUCCESS) {
    std::cerr << "[VIDEO] Cannot start recording: " << canStart << std::endl;
    return;
}

SDKError err = recordingCtrl->StartRawRecording();
if (err != SDKERR_SUCCESS) {
    std::cerr << "[VIDEO] StartRawRecording failed: " << err << std::endl;
    return;
}

std::this_thread::sleep_for(std::chrono::milliseconds(500));
```

The guide marks the `StartRawRecording()` call as critical, because it must come before any video data can be captured by this method. Despite its name, it writes no recording file to disk. Its only effect is to enable raw data capture through SDK callbacks. The call needs host or co-host permissions or special SDK app privileges, and a result of `SDKERR_WRONG_USAGE` may mean that the app lacks them.